A junior developer at a university is told to fetch the choices under the "Faculty" label that the institution uses on its Claude projects. He starts to type the word "Faculty" into the URL and then wonders what the path actually expects.

List Project Tag Values in the Claude Admin API identifies a project tag key by its ID. The path parameter `project_tag_key_id` is a string holding that ID, and tag key IDs are prefixed `tkey_`:

```
GET /v1/organizations/apps/project_tag_keys/{project_tag_key_id}/values
```

If what he has doesn't begin with `tkey_`, it isn't a tag key ID. With the correct ID in place, he sends an organization-level Admin API key with the `read:project_tags` scope plus the header `anthropic-beta: ce-project-tags-2026-10-09`. This part of the Admin API is in beta for eligible Claude Enterprise organizations.